An architecture firm's drafting assistant triggered a report of possible misuse, and the office then closed for a long holiday weekend. Its developer assumes the days off don't count. They do count.

In Enterprise Frontier Safeguards (beta), such a report is a Safety Case, and the time limit for responding is 7 calendar days. The clock starts at the Safety Case's `created_at` value, the moment Anthropic sent it, so the day on which someone first opens the file makes no difference. The developer should compute the deadline from that field and include weekends and holidays.

When 7 calendar days go by with no valid response, Anthropic closes the Safety Case. The matter may not end there, because Anthropic may suspend access if a Safety Case stays unanswered.